**Advisor tool requests: `thinking` belongs to the executor**

The advisor tool, added through the `tools` field of a Claude API request, brings an advisor in alongside the executor. The request's `thinking` field applies to the executor only. Its `type`, and fields such as `display` that go with the type, configure the executor's thinking, and they don't configure the advisor.